A publishing house hosts its own manuscript-formatting agent. Because the files sit in sandboxes on company machines, a developer assumes that chapter text read by the agent never travels any farther, and she writes that in the design document.

Self-hosted Claude Managed Agents works differently. The company runs the server, its database and the sandboxes, but model calls go to the inference provider, the service that answers them (the Claude API by default). Each model call carries the conversation so far, including prompts, tool inputs, and tool results.

When the agent uses a file tool to read a chapter, the text that the tool returns is a tool result, and it becomes part of the conversation that later model calls carry. The same holds for the output of shell commands. Her design document should list prompts, tool inputs and tool results as data that the server sends to the inference provider.